During a code review at a publishing company, Aisha reads a teammate's new gateway for requests from Claude in Slack. The verification code trusts whichever signing method the incoming token claims to use, and she wants to know which methods it should actually allow.

Only one belongs on the list. The identity tokens that Claude Tag presents through Federated agent access are JSON Web Tokens (JWTs) signed with ES256 only. The token's `alg` value names its signing algorithm, and a verifier should reject anything other than ES256, including `none`.

Aisha asks her teammate to restrict the accepted algorithms to ES256 and to refuse every other token. The signature is then verified against the public keys at `https://identity.anthropic.com/agents/jwks.json`. A valid signature shows only that Anthropic issued the token, so the gateway still has to check the subject or the `tenant` claim.